**Gateway connection in Claude for Microsoft 365**

The Gateway connection links the Claude add-in for Excel, PowerPoint, Word, or Outlook to an LLM gateway, a proxy that forwards requests to the organization's chosen model provider. It asks the user for two values. The first is the gateway URL, which is the HTTPS base URL of the LLM proxy, such as `https://llm-gateway.example.com`. The second is the API token that the IT team provided. To check the connection, the add-in sends a test request to the gateway, and if that request succeeds the user sees the main add-in experience.